A backend developer named Tomasz has a teammate's change to look over. He has remarks about a dozen specific lines and would like to attach each one to its line instead of describing locations in a paragraph.

The playground plugin in the GitHub repository anthropics/claude-plugins-official covers this with the playground skill's diff review template, found at `plugins/playground/skills/playground/templates/diff-review.md`. A playground is a self-contained HTML file with interactive controls, a live preview and a prompt that can be copied out. The template says to use it when the playground is about reviewing code diffs: git commits, pull requests and code changes, with interactive line-by-line commenting for feedback.

Tomasz's job matches that description. In a playground built from this template, he clicks the lines that concern him and writes his comments there, and those comments become part of the generated prompt for code review feedback.